**Site names with accents in a travel guide app**

Editors of a travel guide app paste in tourism sites for an agent to consult, and several names contain accented letters. Claude Managed Agents (beta header `managed-agents-2026-04-01`) restricts its `web_search` and `web_fetch` tools through `allowed_domains` or `blocked_domains`, and it rejects non-ASCII characters in those lists. An internationalized domain name has to be converted to its `xn--` (Punycode) form before it is sent.

More generally, each entry is a registrable domain name such as `example.co.uk`, or a subdomain of one such as `docs.example.com`, written as a plain hostname. The permitted characters are ASCII letters, digits, hyphens, underscores and dots. An editor who leaves a single trailing slash, as in `example.com/`, causes no error, because the API ignores that slash.